**Q: The TypeScript tool runner stops by itself after some built-in number of tool rounds, right? What's the default cap?**

There is no default cap. In the Anthropic TypeScript SDK, the beta tool runner created by `anthropic.beta.messages.toolRunner()` puts no limit on tool execution iterations unless you set one. The optional `max_iterations` parameter, a number, sets the maximum:

```ts
const runner = anthropic.beta.messages.toolRunner({
  model: 'claude-sonnet-5-6',
  max_tokens: 1000,
  max_iterations: 10,
  messages: [{ role: 'user', content: 'Find every page that mentions rate limits.' }],
  tools: [searchDocsTool],
});
```

In this example, `searchDocsTool` is your own tool, and 10 is a value chosen for illustration. If you use the `compact-2026-09-04` beta, a compaction response (the summary that replaces the message history) doesn't count towards `max_iterations`.